**Getting a view across matters in the ip-legal plugin**

A practitioner who wants every enforcement letter sent on one mark, across several client matters, needs two conditions met in the ip-legal plugin of Anthropic's claude-for-legal repository. The user must explicitly ask for the cross-matter view, since otherwise only the active matter is loaded. And a flag in the practice-level CLAUDE.md must be `on`. Under the matter-workspace skill's rules, the flag alone is not enough; that flag is `Cross-matter context:`.